The **Claude Approvals** check reports who still has to approve a GitHub pull request, and a repository can make it a required check. Doing so takes admin access to the repository on GitHub. When the repository is private, there is a second condition: it also needs a paid GitHub plan before the check can be required.